Choosing between the Claude Code Analytics API and the Usage and Cost Analytics API comes down to what is being tracked. The Claude Code Analytics API follows code changes and tool usage in Claude Code for organizations on the Claude Platform, reporting daily per-user values such as commits, pull requests, and tool acceptance. It is called with a Console Admin API key. The Usage and Cost Analytics API follows the organization's token usage and costs, for Claude Console and Claude Enterprise organizations.